**Reading the identifiers in Claude Tag domain code and logs**

A handful of strings recur when you manage domain entries, the per-host allow and block rules of a Claude Tag Bundle. This guide explains them using the Python SDK for the Claude Tag API, a beta offered only to Claude Enterprise organizations.

**`apr_` and `capp_`.** An ID starting with `apr_` names a domain entry, and one starting with `capp_` names the Bundle. Both `update` and `delete` on `client.beta.organization.claude_tag.bundles.domains` expect the entry ID first, by position, and the Bundle ID as `bundle_id`. Only `update` adds a `match` object holding the fields to change.

```python
client = anthropic.Anthropic()

deleted = client.beta.organization.claude_tag.bundles.domains.delete(
    "apr_01Tk7mWb4XcQ9dF2yLs8Vn3e",
    bundle_id="capp_011CZkZjLP1cWxj5EtMmdgbq",
)

print(deleted.bundle_domain_id)
```

**`bundle_domain_deleted`.** This is the `type` of the confirmation that the call above returns. The removed entry's ID appears under `bundle_domain_id`:

```json
{
  "type": "bundle_domain_deleted",
  "bundle_domain_id": "apr_01Tk7mWb4XcQ9dF2yLs8Vn3e"
}
```

Treat this line in a log as a reason to recheck network access. Whether the entry was an allow or a block, its removal can let Claude reach more than before.

**`credential_host_restricted`.** This error comes from adding a credential, the key or password that a service needs. It is returned when one of your Bundles, whichever it is, blocks the credential's host on port 443. Look for the blocking entry across all of your Bundles, since it need not sit in the one receiving the credential.